When an artifact should carry Anthropic's look-and-feel, meaning the company's official colors and typography, the anthropics/skills repository on GitHub has a skill written for that job. The situations it is meant for are those involving brand colors, style guidelines, visual formatting or company design standards. The skill is named `brand-guidelines`, its instructions are headed "Anthropic Brand Styling", and the file is `skills/brand-guidelines/SKILL.md`.

```yaml
name: brand-guidelines
license: Complete terms in LICENSE.txt
```